**Counting failed consultations in a response**

Monitoring how often an advisor model fails to deliver guidance means looking inside the response blocks. With the beta advisor tool on the Claude API, a consultation that did not succeed still yields an `advisor_tool_result` block. The reason is one of `model_not_found`, `execution_time_exceeded`, `unavailable`, `overloaded`, `too_many_requests`, `prompt_too_long` or `max_uses_exceeded`, held in `error_code`. The `content` type that marks these cases is `advisor_tool_result_error`, which this Python snippet collects:

```python
failures = [
    block.content.error_code
    for block in response.content
    if block.type == "advisor_tool_result"
    and block.content.type == "advisor_tool_result_error"
]
```